`Budget` on a Managed Agents (beta) session is a creation-time setting. It cannot be added after the session exists, so it has to be part of the create request. In the C# SDK that looks like the following, with the amount in cents (`"2500"` is $25.00):

```csharp
var session = await client.Beta.Sessions.Create(new()
{
    Agent = agent.ID,
    EnvironmentID = environment.ID,
    Budget = new() { MaxListCost = new() { Amount = "2500", Currency = "USD" } },
});
```